**Where does the Zoom plugin's Probe SDK skill get its information, and is it checked against anything besides Zoom's docs?**

The `probe-sdk` skill belongs to the Zoom plugin, a partner-built Claude plugin in Anthropic's `knowledge-work-plugins` GitHub repository. Its source map, `references/source-map.md`, lists five crawled Zoom documentation files stored locally under `tools/zoom-crawler/raw-docs/`. One comes from developers.zoom.us: the Probe SDK get-started page (`docs/probe-sdk/get-started.md`). The other four come from marketplacefront.zoom.us, under `sdk/probe/`: `index.md`, `Prober.md`, `Reporter.md` and `global.md`.

As for a check beyond those docs, yes, the map names one. Under the heading "External Validation Source" it lists a single entry, `zoom/probesdk-web`, kept separate from the crawled pages.